`retry-after` and `x-should-retry` are two response headers that steer retries in the Anthropic C# SDK. The first controls timing: between attempts, the SDK waits as long as `retry-after` says, or it uses a short exponential backoff. The second controls the decision itself. When a Claude API response carries `x-should-retry`, with a value of `true` or `false`, the SDK obeys that value instead of looking at the HTTP status.